A travel-planning agent has web search and web fetch enabled, yet every lookup comes back with nothing. Its developer suspects the tools are broken, since they don't even run in the sandbox that he locked down.

The cause lies in the Claude Managed Agents (beta) environment, the configuration for the agent's sandbox. His networking setting is:

```python
{"type": "limited", "allow_package_managers": True}
```

When networking is `limited`, the `allowed_hosts` list governs web search and web fetch as well, despite their running outside the sandbox. He listed no hosts, so the tools return no pages and no search results. The fix is to add the hosts that the agent needs to that list.

The field's spelling depends on the SDK language. It is `allowed_hosts` in Python, `allowedHosts` in Java and PHP, and `AllowedHosts` in C# and Go.